Sending several interim reports on a test run does not finish the tool call behind it. As long as each later `tool_result` block has `status: "running"`, it is a progress update, and the Claude Messages API still treats the call as running. Only a final result placed in `messages`, meaning a block that lacks that status, brings it to an end. This lifecycle applies solely to calls whose very first result had `status: "running"`, which the async tools feature (select models, Claude Opus 5.5 included) names async calls.